**A second thinking block after the tool result**

After the mock `weather` tool's output was sent back in the Claude Cookbook's single-tool example, Claude Sonnet 5.5 did not go straight to its recommendation. The follow-up response from the Claude API began with a new thinking block, carrying its own signature, and the final text came after it. The request used `thinking={"type": "adaptive", "display": "summarized"}` with effort `"xhigh"`. With adaptive thinking this is something the model may do, and it requires no beta header on Claude Sonnet 5.5. Reasoning of this kind about tool results is called interleaved thinking.